**I already ship my Rust CLIs on crates.io and would like to do the same with my MCP server. What's the tradeoff if I list it that way in the MCP Registry?**

Use `registryType: cargo` in your `server.json`, the metadata file for your Registry listing. Your server is then distributed as source via crates.io, which is idiomatic for the Rust ecosystem and consistent with how Rust CLIs are typically published.

The cost lands on your users: they need the Rust toolchain (`rustup`) in order to run `cargo install`. If that requirement is a problem for your audience, the MCP Registry also accepts MCPB packages (`registryType: mcpb`), which are prebuilt binaries needing no toolchain. The Registry is currently in preview, so breaking changes may occur.